**`path_prefix` in List Memories (Amazon Bedrock)**

`path_prefix` is an optional string query parameter of List Memories in the Claude API beta on Amazon Bedrock. When it is set, the response includes only memories whose path starts with that prefix, such as `/notes/`. When it is omitted, the whole memory store is listed. The value appears in request URLs, so it must not include secrets or personally identifiable information.

```
GET /anthropic/v1/memory_stores/{memory_store_id}/memories?path_prefix=/notes/
```